The /setup-zoom-mcp workflow in the partner-built Zoom plugin has five steps, and the final two deal with constraints and a first trial build. Step 4 tells Claude to call out auth, scope and client capability constraints. Step 5 reads: "End with a minimal proof-of-concept sequence." They follow the steps that classify the goal, identify the MCP surface and define REST API responsibilities.